A sandboxed command on macOS sometimes needs to clone a git repository, or start a new one, in the session's working directory. The Claude Agent SDK for TypeScript has a setting that permits both actions. It arrived in release 0.3.346 as part of the `Settings` type, and its name is `sandbox.allowNewRepositories`. The permission it grants is tied to macOS and to the working directory.